Searching for a special flag that marks a tool as long-running, a developer of a firmware build assistant comes up empty. Anthropic's example loop for async tools on the Claude Messages API uses no such flag. Its slow background tool, `run_tests`, has a `name`, a `description` and an `input_schema`, exactly like the quick `list_packages` tool. The addition is the wait tool beside them, shown here in Python:

```python
tools = [
    {
        "name": "run_tests",
        "description": "Run the test suite of one package. A run takes minutes.",
        "input_schema": {
            "type": "object",
            "properties": {
                "package": {"type": "string", "description": "The name of the package"}
            },
            "required": ["package"],
        },
    },
    {
        "name": "list_packages",
        "description": "List the packages in the repository.",
        "input_schema": {"type": "object", "properties": {}},
    },
    {"type": "wait_20261101", "name": "wait", "max_wait_seconds": 600},
]
```

The developer's loop handles the background work, on a model that supports async tools.